`availableModels` and `alwaysThinkingEnabled` are two Claude Code settings about models and responses. The first restricts which models users can pick. The second can turn extended thinking off for every session. Each key is valid in any settings file: `~/.claude/settings.json` for the user, `.claude/settings.json` for the project, `.claude/settings.local.json` for local settings, or the managed settings an organization deploys.